**Q: We only use Claude Platform on AWS as the home for profiles, and inference runs on Bedrock. So the gap in ban reporting isn't our problem, is it?**

It is. The caveat follows the organization that holds the profiles. The enforcement fields of user profiles on Claude Platform on AWS don't always report restrictions and bans. That stays true when you pick a Claude Platform on AWS organization, instead of a Claude API one, to create profiles for Amazon Bedrock or for Claude Models on Google Cloud (Google managed).

Both of those platforms can refuse requests for a user profile that has an open restriction or ban, so an empty enforcement field isn't proof that a customer is clear. Weigh this before linking, because you can't unlink an account or project yourself.